Placing critical directions at the top of a skill, marking them with `## Important` or `## Critical` headers, and repeating key points where needed all help them get noticed. Concise wording, bullet points, numbered lists and separate files for detailed reference keep the text short. Anthropic's guide to building skills for Claude recommends these edits when a skill loads but Claude doesn't follow it: the first group addresses buried instructions, and the second addresses instructions that are too verbose.